Prompt caching in Claude works in two phases, a write and a read. On the initial request, Claude processes the message and writes the computational work to a cache. On follow-up requests, when it sees the same content again, it reads the previously processed work from the cache instead of starting over. The content must match exactly for a read to occur, and the cache has a short lifespan.